# Worked example: bringing Claude in Chrome back to an Enterprise organization

Priya is the Primary Owner of an Enterprise organization that disabled Claude in Chrome some time ago. She now wants staff to have the extension, which lets Claude read, click and navigate websites for them, with its side panel running as a Claude Cowork session.

**Finding the current state.** Priya signs in and opens **Organization settings > Claude in Chrome** at claude.ai/admin-settings/browser-extension. An Owner account would also work, and Team plans have these admin controls too. On Enterprise plans the extension is on by default unless it was already disabled, which explains why hers is off. It would also be off in an organization that has enabled HIPAA, until an Owner turned it on from this page.

**Limiting sites.** After reading "Use Claude in Chrome safely", she adds a short set of sites to the allowlist, the list of sites Claude is permitted to access. This follows the recommendation to start restrictive for the security of the organization's data and expand as the extension's behavior becomes familiar.

**Enabling the Cowork side panel.** She takes three actions:

1. She enables Cowork in the cloud in **Organization settings > Cowork**.
2. She toggles **Enable for your team** on in **Organization settings > Claude in Chrome**.
3. She deploys the extension with the company's Chrome management tools. Having users install it from the Chrome Web Store was the alternative.

**Telling people.** Enabling the extension for an Enterprise organization sends users no automatic notification, so Priya posts an announcement in the company's internal channel.